`not_attested` and `descriptive` are the two `rating` values in the Compliance API's Security posture response that are neither a pass nor a failure, and each needs a look at `status` before counting. Entries rated `not_attested` include those with `status` `attestation_not_enabled`, meaning that nobody can attest to the control; the Security posture page shows them as Descriptive and leaves them out of its count. Entries rated `descriptive` can include a control that could not be read, which has `status` `not_evaluated`.